**Hi! A colleague mentioned that Anthropic federation rules can take a `condition`. Our workloads run on Google Kubernetes Engine. What would we put in one?**

On Google Kubernetes Engine (GKE), use it to pin the Google Cloud project. A federation rule determines which Google-signed identity tokens can be exchanged for Claude API access tokens under Workload Identity Federation, and this `condition` restricts the rule to one project's nodes:

```text
claims.google.compute_engine.project_id == "my-project"
```

Replace `my-project` with your own project ID. This check is meant for identity tokens requested with `format=full`, so make sure your workload asks the metadata server for that format. The condition works alongside the rule's other controls: the full numeric unique ID in `claims.sub`, the service account address in `claims.email`, and an exact `audience`.